**Q: Why does Claude Desktop's local Microsoft 365 connector need `*.svc.ms`? We're on GCC High, so I figured that host was for commercial tenants only.**

Allow `*.svc.ms` on every cloud, including yours. Microsoft lists it with the SharePoint and OneDrive endpoints for commercial and GCC, GCC High, and DoD tenants.

The local Microsoft 365 connector in Claude Desktop on 3P needs it for PDF versions of Office documents, such as Word and PowerPoint files. To get one, the connector follows a Microsoft Graph redirect to a host that Microsoft chooses. On a commercial tenant, that host is under `*.svc.ms`. Since the connector calls Microsoft directly from each user's device, the devices themselves need outbound HTTPS access to `*.svc.ms`.